Version 2.1.335 of the Claude Code VS Code extension is a threshold for restoring plan mode (the **Plan** permission mode) on resume. Claude Code restores it only if you switched to plan mode in that version or later when any of these holds:

- The extension chooses the starting permission mode from the `claudeCode.initialPermissionMode` setting or from the mode you selected in an earlier conversation.
- The `claudeCode.claudeProcessWrapper` setting is configured.
- A deny rule removes the `ExitPlanMode` tool.
- The `permissions.denyInsteadOfPrompting` setting is on.